**Sorting failed jobs into the right queue**

A mapping company has an agent tag thousands of street photos. Every failed job lands in one inbox, where an engineer works out the cause by hand.

Claude Managed Agents (beta) labels the cause. When a workflow run (one execution of an agent-written, multi-agent program) ends in `error`, the `result` on `workflow_run.status_ended` has an `error.type` to route on:

- `timeout_error`: the run reached its lifetime limit, which the agent can set.
- `program_error`: the workflow's code failed, it broke a workflow rule other than a limit, or a thread failed or couldn't be created and the workflow let that end the run.
- `thread_limit_error`: the run went over the limit on the agents a workflow starts.
- `unknown_error`: the server couldn't continue the run, or the run went over one of the server's other workflow limits.

Treat an unrecognized `error.type` as an error too.